**Q: I can't use structured outputs, so my prompt just asks for JSON. Claude Sonnet 5.5 writes paragraphs of calculation first and my parser blows up. Is the answer itself bad?**

Usually the answer is right. When JSON is requested only through the prompt and the task takes a few steps, Claude Sonnet 5.5 often does its working in the response text and puts the JSON at the end. What breaks is a parser that treats the entire response as one JSON document.

Two changes help on the Claude API. Extract the last JSON value from the `text` blocks rather than parsing everything. Also consider `xhigh` effort with adaptive thinking, where Claude Sonnet 5.5 reasons in its thinking and nearly always returns only the JSON.